**Q: For a Zoom transcription bot, I assumed I should join with the camera off but audio left on. Is that the usual setup?**

That matches the join pattern in the Zoom plugin's meeting-bots guide. It sets `isVideoOff = true` because bots typically don't need video, and `isAudioOff = false` because transcription needs audio. The bot joins with the user type `SDK_UT_WITHOUT_LOGIN`, supplying the meeting number, a display name and the password:

```cpp
JoinParam joinParam;
joinParam.userType = SDK_UT_WITHOUT_LOGIN;
JoinParam4WithoutLogin& param = joinParam.param.withoutloginuserJoin;
param.meetingNumber = meetingNumber;
param.userName = "My Transcription Bot";
param.psw = password;
param.isVideoOff = true;
param.isAudioOff = false;

err = m_meetingService->Join(joinParam);
```

The guide's full example also sets a ZAK or OBF token on `param` before calling `Join`.